**Add a Telemetry Destination Workspace**

Add a Telemetry Destination Workspace is one of the Claude API's beta organization endpoints. It adds one workspace to a telemetry destination's workspace list. The operation uses the `POST` method, and its path carries two placeholders: `{destination_id}` for the destination whose list changes, and `{workspace_id}` for the workspace being added.

```
POST /v1/organizations/telemetry_destinations/{destination_id}/workspaces/{workspace_id}
```